**Q: My meeting prep and weekly recap from Claude Tag land in my DM, but I'd like a colleague to read them as well. Is copying them out the only way?**

No. Only you can read a direct message (DM) with Claude Tag, so use a channel of your own when someone else should see the posts. The same routines, meaning the recurring posts you set up by telling Claude once when to post and what to include, can run in a channel with only you and Claude in it. People you invite can then read them.

Using your own calendar, email or documents there works differently: Claude asks your permission, accesses them as you, and lets you preview a post before it appears.